Symmetry at the protocol layer with directionality kept at the transport layer, such as the direction of HTTP POST requests, was the picture drawn of a more peer-to-peer Model Context Protocol (MCP). In it, clients might also request sampling, meaning model output, from servers. The starting point was a client exposing tools, including other servers' tools forwarded with possible namespacing, for a server's tool loop. SEP-1577, created on 2025-09-30, raised this as a follow-up it did not adopt: allowing servers to list and call clients' tools.